The QuickDesign CLI (@quickdesign/cli) is designed to work inside pipelines, a quality that its README labels "Ship-ready". It writes JSON to stdout, sends diagnostics to stderr and returns exit codes. For reading results directly in a terminal, the optional `--human` flag pretty-prints the output, as in this Spy Brands search of the competitor ad library:

```bash
quickdesign spy brands --search "Kizik" --human
```